**Whose numbers are in the `anthropic-ratelimit-tokens-*` headers: the organization's or the workspace's?** *We run several Claude API workspaces, some capped and some not.*

It depends on which limit is tightest. These three headers (`anthropic-ratelimit-tokens-limit`, `anthropic-ratelimit-tokens-remaining` and `anthropic-ratelimit-tokens-reset`) display the values of the most restrictive limit currently in effect.

Suppose one of your capped workspaces has exceeded its per-minute token limit. Responses then carry that workspace's per-minute token rate limit values in those headers. Where workspace limits don't apply, the headers return the total tokens remaining, and "total" means input tokens plus output tokens. When you need to know which workspace a response relates to, read `anthropic-workspace-id`, which holds the ID of the workspace that your API key or access token resolved to.